`root-cause-capa` is the investigation skill in Anthropic's Claude for Manufacturing plugin; CAPA stands for corrective and preventive action. It lays sensor history, inspection measurements, maintenance records and prior tickets on a single timeline, but first checks that the clocks in those systems agree, and it will not draw a correlation when they do not. Control charts and clustering are computed, not judged by eye. The output is a ranked set of candidate causes, each with evidence for and against it, plus the cheapest test that would settle which one is right.